The Light connector in the Claude marketplace opens the accounting side of Light, a company finance platform, to Claude. Once connected, it lets a user ask Claude to search the chart of accounts and tax codes. The user can also have Claude run and edit financial reports, which are scoped to the user's company. One of the connector's listed tools is `search_accounts`.